**`CLAUDE_CODE_DISABLE_BUNDLED_SKILLS`**

`CLAUDE_CODE_DISABLE_BUNDLED_SKILLS` is an environment variable that, set to `1`, turns off Claude Code's bundled skills for one session. It is the per-session counterpart of the `disableBundledSkills` key in settings.json. Whichever of the two turns bundled skills off, the other can't turn them back on. For example, `"disableBundledSkills": false` in a settings file doesn't restore bundled skills in a session where the variable is `1`.

```
CLAUDE_CODE_DISABLE_BUNDLED_SKILLS=1
```